"Has anyone published a number for how much faster code gets merged?" an engineering manager asks while drafting a proposal for AI coding tools. His director wants a reported outcome from a real company before reading any further.

One such number comes from Travelers. Anthropic's customer case study "Deepening risk expertise through AI" names two headline results for the company, and one of them is a 50% reduction in time to merge code. The other is that nearly 25,000 employees have Claude assistants. The same case study says that Travelers teams are merging code into Travelers' environment faster and that Claude Code advances the company's engineering practices.

The manager cites the 50% as a result that Anthropic reported for Travelers, and he labels the measure precisely: it concerns the time taken to merge code.